A naming format for Model Context Protocol (MCP) tools has to serve names written for people to read as well as names generated by machines, and it should leave room for hierarchy and namespacing with characters such as `/` and `.`. It should also make names predictable and interoperable across clients without blocking valid use cases through needless restrictions. These aims are the stated goals of SEP-986, a proposal created on 2025-07-16 that records the accepted design; binding requirements are in the current MCP specification.